**Q: Ruby dev here. What can an ordinary messages call do on Bedrock mantle, and which other Claude endpoints come with it?**

Claude in Amazon Bedrock serves the Messages API at `/anthropic/v1/messages` on `bedrock-mantle`. With the Ruby SDK:

```ruby
require "anthropic"

client = Anthropic::BedrockMantleClient.new(aws_region: "us-east-1")

message = client.messages.create(
  model: "anthropic.claude-opus-5-5",
  max_tokens: 1024,
  messages: [{role: "user", content: "Hello, Claude"}]
)
```

Supported features include prompt caching, thinking, citations and structured outputs, plus Resumable Messages, which is in beta. Five API endpoints are not offered on `bedrock-mantle`: Message Batches, Models, Admin, Compliance, and Usage and Cost. Any code that calls one of those five has no matching endpoint there.